A freelancer has written a function that looks up the current status of a bike shop's repair tickets. She sends a customer's question, "Is my bike ready?", to Claude through Amazon Bedrock, but she sends only the question and says nothing about the lookup. She wonders how Claude is supposed to know that ticket data can be fetched.

In Claude tool use, which gives Claude access to external data, this is the job of the first step, the initial request. Her server sends Claude the question along with instructions on how to get extra data. In code, she creates a JSON schema specification for her tool function and includes the schema with the request. Claude can then analyze the question and ask her server for the ticket data it needs.